**What a setup token authorizes**

A setup token is the credential that the Claude Enterprise MCP tunnel stack's setup component uses to add a certificate authority (CA) to the tunnel, through the tunnel certificate API, which is in beta. Once the CA is added, the tunnel trusts the server certificate of the stack's proxy, `mcp-proxy`. Anyone holding the token can add or revoke a CA on that tunnel. claude.ai displays it one time only. Its lifetime is 1 day, or 7 days when the Owner picks that under **Expires in**.